Tenants of a self-storage company type requests into a web form, and a thin backend passes the text along unchanged to an agent with shell access to the unit records. The developer relies on the server's per-call judgment to keep tenants from triggering anything drastic.

Under the `auto` permission policy in Claude Managed Agents (beta), whatever is posted in `user.message` events counts as your intent, and intent can lead the server to allow a call it would otherwise deny. Untrusted end-user input relayed in those events counts too, so a tenant's wording can help get a call allowed.

The remedy is `always_ask`, which holds each call for approval, on any tool that tenant should not run without review. In Python:

```python
tools = [
    {
        "type": "agent_toolset_20260401",
        "default_config": {"permission_policy": {"type": "auto"}},
        "configs": [
            {"name": "bash", "permission_policy": {"type": "always_ask"}},
        ],
    },
]
```